When a Model Context Protocol (MCP) contributor has a bug with steps that reproduce it, a fix for the documentation, a CI/CD or infrastructure problem, or a release task or milestone to track, the matter is something that someone can act on. Actionable work of this kind is filed in the project's GitHub Issues, the channel that SEP-994, dated 2025-07-17, designates for it.